**Decision guide: what to act on after a Managed Agents `session.error`**

Beta Managed Agents sessions on the Claude API report problems as `session.error` events, available from `GET /v1/sessions/{session_id}/events`. The value of `error.type` determines where to act.

**Is it `billing_error`?** Resolve the billing state. The organization or workspace is out of credits or has reached a spend limit, so it cannot make model requests. A retry with the same credentials will not succeed.

**Is it `credential_host_unreachable_error`?** Compare two settings. An `environment_variable` credential lists a host in `auth.networking.allowed_hosts` that the environment's network policy does not permit. The error's `credential_id` names the credential and `vault_id` names the vault that contains it.

**Is it `compaction_limit_reached_error`?** No request failed. The context was compacted (summarized) the maximum number of times in a row while the model produced no message and no tool call, so the turn stopped. The next `user.message` starts a new turn.

**Is it `repository_authentication_error`?** Check the repository credentials: the host either rejected them or required some and received none. The session has not stopped. Its `retry_status`, the field that says what the client should do next, is always `retrying` for this error, since the session carries on without the repository.

**Is it `media_download_failed_error`?** Check the URL of the image or document, which could not be downloaded. Here too `retry_status` is always `retrying`, and the session continues without that content block.

In the last two cases the session is still running, but the agent lacks an input that it was meant to have.